The requirements for promptable and non-promptable offerings are a set of rules for businesses that offer Enterprise Frontier Safeguards (EFS) to their own customers, called end customers. They cover which end customers an offering can serve, how many user profiles it needs, and how to organize the traffic. They aren't the place to begin for zero data retention (ZDR). Work on ZDR starts with checking which end customers are eligible.